Rowan, Rocket Money's financial agent built on Claude, is designed to be auditable because it handles money. Structured outputs let the team run evals, or tests of the system's results, against deterministic results instead of asking a model to grade itself. Classifier fall-throughs catch off-topic requests early, so a conversation never drifts away from money.